# Pairing session: a mentor explains the Claude Rust SDK example

Dana, new to the team, has this program open, and Luis is answering her questions.

```rust
use anthropic::{
    Client,
    types::messages::{MessageCreateParams, MessageParam, Model},
};

#[tokio::main]
async fn main() -> anthropic::Result<()> {
    let client = Client::from_env()?;
    let params = MessageCreateParams::builder()
        .model(Model::ClaudeOpus5_6)
        .max_tokens(1024)
        .messages([MessageParam::user("Hello, Claude")])
        .build();
    let message = client.messages().create(params).await?;
    println!("{}", message.text());
    Ok(())
}
```

**Dana:** What did you install to get this far?

**Luis:** Two crates. Anthropic's Rust SDK is `anthropic` on crates.io, and it is a beta. I ran `cargo add anthropic`, then `cargo add tokio --features macros,rt-multi-thread`.

**Dana:** Why does it need the second one?

**Luis:** The request is awaited inside an async `main`. That function carries `#[tokio::main]` and returns `anthropic::Result<()>`.

**Dana:** Walk me through the body.

**Luis:** `Client::from_env()?` creates the client. The builder takes the model, here Claude Opus 5.6, a limit of 1024 tokens and one user message, and `.build()` finishes it. Then `client.messages().create(params).await?` sends the request, and `message.text()` gives the reply's text.

**Dana:** Where do the three types in the inner braces live?

**Luis:** `MessageCreateParams`, `MessageParam` and `Model` are all in `anthropic::types::messages`. `Client` is imported directly from `anthropic`.

**Dana:** What should I study next?

**Luis:** The Claude Cookbook at platform.claude.com/cookbook has code samples and patterns. If you want a deployable project to build on, look at the starter apps in the GitHub repository `anthropics/claude-quickstarts`. Interactive courses are at academy.claude.com/courses, and Claude Code, the agentic coding assistant, is documented at code.claude.com/docs.